An engineer building on the Agent SDK who wants visibility into an agent should turn to Agent SDK observability. A colleague watching Claude Code usage needs Claude Code monitoring, and one tracking Cowork needs Cowork activity monitoring with OpenTelemetry. These three dedicated guides take the place of the OpenTelemetry tracing guide for the Claude API and the Anthropic SDK when the product is the Agent SDK, Claude Code, or Cowork.